Running her weekly report of guests who accepted invitations to the team's Claude artifacts, an operations analyst at a logistics firm finds an address ending in `@accepted-by-link.invalid` and suspects a bug in her export. The value is intended. In the Compliance API activity feed (`GET /v1/compliance/activities`), the `invitee_email` field of a `claude_artifact_invite_accepted` activity normally holds the address the invitation was sent to. When the person accepts using an account with a different address, the field holds that placeholder instead.

To recover the address that was invited, she reads `claude_artifact_invite_id` from the accepted activity and looks up the `claude_artifact_invite_created` activity with the same ID, whose `invitee_email` has the real address. One request can fetch both types:

```
GET /v1/compliance/activities?activity_types[]=claude_artifact_invite_accepted&activity_types[]=claude_artifact_invite_created
```